**Loading a plugin's skills while managing its servers yourself**

Wei's company hosts agents with the Claude Agent SDK for TypeScript and opens all MCP (Model Context Protocol) connections through its own connection manager. He wants a plugin's skills and hooks, but not a second reading of the plugin's `.mcp.json`. His workaround is to copy the plugin folder and delete that file before loading it.

Version 0.3.172 let the SDK `plugins` option accept `skipMcpDiscovery: true` per plugin. It is meant for a host that manages a plugin's MCP connections itself: the host can load skills and hooks from the plugin path without the engine re-reading the plugin's `.mcp.json`.

Wei adds `skipMcpDiscovery: true` to that plugin's entry in `plugins`, points it at the original folder and removes the copy step. Because the flag is set per plugin, it applies only to the entries that include it.